None of the four platforms that support Anthropic's feature for autonomous agents lists it as anything other than beta. Those platforms are Claude Models on Google Cloud (Anthropic managed), Claude Platform on AWS, Amazon Bedrock and the Claude API. The feature is Claude Managed Agents, and the beta header that identifies it is `managed-agents-2026-04-01`.